# Oral exam: when does a refusal survive server-side fallback?

*Topic: the `fallbacks` field of the Claude API, in beta under `server-side-fallback-2026-07-01`.*

**Examiner:** A request sets `fallbacks` to `"default"`. Who picks the second model?

**Candidate:** The category of the safety classifier's refusal selects it, using routing that Anthropic defines for each model and can change.

**Examiner:** That model declines as well. How many more tries?

**Candidate:** None. Default routing is a single level deep, so the second refusal is what the caller receives.

**Examiner:** Give cases where no second model runs under `"default"`.

**Candidate:** The category may have no recommended model. It may be excluded from server-side fallback. Or the caller can't access the routed model, which is dropped with no error, and nothing is left for the category. In each case the refusal stands. Separately, if the requested model has no fallback models, the request runs on it alone.

**Examiner:** Does routing pass over models for other reasons?

**Candidate:** Two. It skips models that lack async tools support when the request uses async tools, and it drops a model that would resize an image sent with `"oversized_image": "error"`.

**Examiner:** Can I defeat an excluded category by listing three models?

**Candidate:** No. If the requested model or any fallback model refuses in an excluded category, the API returns that refusal and stops trying.

**Examiner:** And with structured outputs?

**Candidate:** A request with a schema might get no fallback. The API can accept a schema that it can't enforce on a fallback model. That model and all later entries then get no attempt, and the refusal comes back.

**Examiner:** How do I tune the model that default routing picks?

**Candidate:** You can't, because there is no entry to hold settings. Name models in a list instead.